The k12-lesson-differentiation skill, in Anthropic's anthropics/k12-teacher-skills repository, specifies how its four Word documents (a teacher plan and worksheets for groups A, B and C) reach the teacher. Claude is to present all four together and attach the teacher plan last so that it lands on top. The skill's stated reason for that order is that chat surfaces stack newest-first.